A number theorist starts a long automated attack on a conjecture, and a worker's answer in an early round looks like a full proof. He wonders whether the run can stop right there. With the math-proof plugin's siege skill (`/math-proof:siege`), the judge sub-agent may conclude before round MIN_ROUNDS only when the claims ledger, the file of PROVED, REFUTED and OPEN claims, meets two conditions. First, the headline goal must be settled as a PROVED or REFUTED line tagged [GOAL], in the form "PROVED: [GOAL] …". Second, the ledger must hold at least two PROVED lines tagged [AUDIT], each one a certification from a separate verify query that checked the written proof. One promising answer is therefore not enough. If the ledger does not yet qualify, the judge composes another wave of queries.